# Questions and answers: what the Zoom Meeting SDK skill points to

These answers describe `build-zoom-meeting-sdk-app`, a reference skill in the partner-built Zoom plugin from anthropics/knowledge-work-plugins. It supports embedding Zoom meetings with the Zoom Meeting SDK.

**Which platforms have guides?**
Web, Windows, macOS, Linux, iOS, Android, React Native, Electron and Unreal Engine.

**Which of those does it call wrappers?**
Three. React Native is an iOS/Android wrapper. Electron is a desktop wrapper, documented with module controllers and raw data. Unreal Engine is a C++/Blueprint wrapper, and its reference map carries version-lag notes.

**What UI choices exist on the web?**
Client View delivers Zoom's UI as a full page. Component View is extractable and customizable, and it places the meeting inside a div. The Web reference covers both.

**Which feature topics have their own references?**
The list covers SDK JWT (JSON Web Token) generation, bot authentication (ZAK vs OBF vs JWT tokens), managing breakout rooms programmatically, AI Companion controls in meetings, webinar SDK features, and joining multiple meetings or instances. For diagnosing problems there is a signature root-cause playbook, a triage intake document on what to ask first, and a troubleshooting document.

**Where is official sample code?**
The skill lists eight repositories by Zoom under github.com/zoom. Web developers have `meetingsdk-web-sample` and the npm entry `meetingsdk-web`, with framework samples in `meetingsdk-react-sample`, `meetingsdk-angular-sample` and `meetingsdk-vuejs-sample`. The auth sample is `meetingsdk-auth-endpoint-sample`. Linux has two: `meetingsdk-headless-linux-sample` and `meetingsdk-linux-raw-recording-sample`.